To let a specific person DM a Telegram bot that is connected to Claude Code, the Telegram plugin needs that person's numeric user ID, stored in quotes as a string such as `"412587349"`. These IDs go in the top-level `allowFrom` array of `~/.claude/channels/telegram/access.json`. A separate setting decides what happens when someone outside that array writes to the bot. With the value `"pairing"`, for instance, the stranger receives a pairing code and the message is dropped. That setting is the `dmPolicy` key.

```jsonc
"allowFrom": ["412587349"],
"dmPolicy": "pairing"
```